**Avoiding pythran build issues during setup**

Build issues with pythran can get in the way when installing the Python packages for embedding-based tool search with Claude. Passing `--only-binary :all:` to pip avoids them, while adding `-q` reduces the output. If updated packages are not picked up afterwards, the notebook kernel may have to be restarted. Both flags appear in this notebook command:

```python
%pip install --only-binary :all: -q anthropic sentence-transformers numpy python-dotenv
```

This is the setup step of "Tool search with embeddings" in the Claude Cookbook.